A parser for Security posture events from the Activity Feed in Anthropic's Compliance API can meet input that it was not written for, and three rules cover those cases. An unexpected field is ignored. A key that is missing gets the same treatment as a key set to `null`. A value that is not among the documented ones is passed through, and this holds for any field, including `action` (what changed in the attestation) and `control` (the security control's identifier).